Compliance API integrations can deliver Claude organization events to downstream security tooling, such as a SIEM (security information and event management system). Changes on the Security posture page are among the data that can reach a SIEM and other security tools this way. Designing the integration involves three decisions: which pattern you use to consume the feed, how you correlate events in the SIEM, and what your retention approach will be.